**Before auto-raising the budget, my service needs to be sure the budget is what paused the run. What should it check?**

Not the run event: in Claude Managed Agents (beta), `workflow_run.status_idle` gives no reason, and the cause could be the budget or your own interrupt. Look at the session instead. If its `stop_reason` is `budget_reached`, the budget paused the dynamic workflow run.

Sometimes the session reports `requires_action` at that moment, so `budget_reached` isn't shown there. Two checks cover that case:

- Compare the session's `usage.list_cost` with its budget.
- Search for a `session.thread_status_idle` event from one of the session's threads whose `stop_reason` is `budget_reached`.

The distinction is worth making, because a budget change might not resume a run that an interrupt paused; that run calls for a `user.message` asking the agent to resume.